The quickdesign skill tells Claude not to push QuickDesign's MCP path on users who are clearly in Claude Code with the QuickDesign CLI installed. In that setting the skill considers the CLI path, the local `quickdesign` binary, both faster and richer. The difference is given in numbers: the CLI covers all 25 tools, while Phase 1 of the remote MCP server ships only 10.